**Partial Success (plugin-dev, mcp-integration)**

"Partial Success" is a response-handling pattern in the mcp-integration tool-usage guide of Anthropic's plugin-dev toolkit for Claude Code. It applies to batch operations that make several Model Context Protocol (MCP) calls, some of which fail. The guide recommends keeping separate records of what succeeded and what failed, and then reporting a summary.

```markdown
Steps:
1. Batch operation with multiple MCP calls
2. Track successes and failures separately
3. Report summary:
   - "Successfully processed 8 of 10 items"
   - "Failed items: [item1, item2] due to [reason]"
   - Suggest retry or manual intervention
```